**Q: There are two contexts in play in my handler: the one that came in, and the one the OpenTelemetry tracer's `Start` hands back. Which should the Anthropic Go SDK call receive?**

Use the one that `Start` returns. That `ctx` carries your new span, and passing it to the SDK call is what makes the SDK span nest under your application's span.

```go
ctx, span := otel.Tracer("my-service").Start(ctx, "summarize_issues")
defer span.End()

message, err := client.Messages.New(ctx, params)
```

Here "my-service" is the tracer name and "summarize_issues" is the name of your span. The returned context is assigned to `ctx`, so the `client.Messages.New` call below it uses the right one. Closing the span is your application's job, which `defer span.End()` takes care of when the function returns.